**Decision Guide: Does the Claude Community Ambassadors Program Fit You?**

Anthropic's Claude Community Ambassadors program supports people who lead the Claude community in their city. Four questions help a prospective applicant judge the fit.

**Do you recognize yourself in Anthropic's profiles?** There are three. If you organize meetups, lead local groups, or have a visible presence on Discord, Reddit or X, you match the community builder. If you have worked hands-on with Claude Code or Claude Cowork and can help others get started and go deeper, you match the technical user. If you are excited about Claude and Anthropic's mission, help others learn and give honest feedback, you match the Claude advocate.

**Do you have the expected background?** Lacking a developer title is no barrier. Applicants should, however, have used Claude Code or Claude Cowork in a meaningful way and should have a track record of community involvement.

**Are you looking for paid work?** If so, the program won't provide it, because it doesn't include direct payment. What it offers instead includes event sponsorship, API credits, networking, swag and recognition. Anthropic provides the event sponsorship, API credits, swag and resources at no cost to the Ambassador.

**Can you keep hosting?** Membership continues for as long as you host events and stay engaged. Should your circumstances change, you can step away from the program and reapply when you are ready.